The `uom` column in the consolidated dataset contract (version 6) of the claude-for-manufacturing plugin, in the anthropics/claude-plugins-official repository, records the unit of measure for a quantity. It is a string, it is required alongside any `qty`, and it is never inferred. Its counterpart for money is `currency`, an ISO 4217 code required alongside any `amount`, which holds a standard cost, PO cost or sales price. Both columns sit among the contract's quantity columns, which follow rule 5: differing units of measure are flagged rather than silently summed.